Approving two of Claude Code's stops in a single message has a cost: the first report goes unread. The remedy is one reply per stop, and the stops continue at a rate of one per change for anyone who keeps going after the initial subagent fold. If a stop gets skipped, the line "stop and give me the check-in for the last step" asks for it. This guidance on check-ins comes from the runbook for the support-desk example of single-agent-loop-kit.